# Handover note for the incoming owner of a Claude Platform on AWS workload

You are inheriting a service that calls Claude Platform on AWS, the Claude API platform that Anthropic operates for AWS account holders. These are the points that took longest to learn.

**Where to manage it.** Use the AWS Console and the Claude Console (`platform.claude.com`), which you access through the AWS Console. Charges come through AWS Marketplace. The Amazon Bedrock console belongs to Claude in Amazon Bedrock, an AWS-native service that is billed as AWS service usage.

**What it is not.** The Claude Console also manages direct Anthropic accounts, which are a different product. Those accounts cover the first-party Claude API and claude.ai plans, Anthropic bills them, and they are managed at claude.ai as well.

**Who sets the limits.** Anthropic manages our rate limits and quotas, whereas AWS manages them on Bedrock. The capacity pool is separate from those of the first-party Claude API and Amazon Bedrock, and workloads may run on several of these platforms with failover between them.

**How the network can reach it.** AWS PrivateLink is supported if you want to connect the VPC (virtual private cloud) to the endpoint.

**Where the work runs.** Look up when the workspace was created. Anthropic processes requests, runs inference and stores workspace content (prompts, outputs, files, Skills, batches and the like) on AWS infrastructure, but for workspaces created before September 18, 2026, 00:00 UTC, any of the three might happen outside AWS. Whatever the date, subservices might change without notice. To pin inference to a specific geography, set `inference_geo` on each request.